A property manager clicks outside a small form by mistake while approving a repair order, and the tool records that she refused. The engineer behind the tool realises his code lumps every non-answer together and asks whether it should.

The form was shown through elicitation, the MCP (Model Context Protocol) feature that lets a server ask for input during a tool call. Besides `accept`, a response can have the action `decline`, meaning the user explicitly said no, or `cancel`, meaning the user dismissed the form by escape or clicking away. The elicitation reference of the `build-mcp-server` skill in Anthropic's `mcp-server-dev` plugin advises treating the two differently if it matters, because `decline` is intentional while `cancel` might be accidental. For the repair order it does matter, so his code should test the action and log a refusal only on `decline`.